**Model Garden as a sign of the Google managed Claude service**

Model Garden is the part of the Google Cloud console where each model has its own card. It helps identify which of Google Cloud's two Claude services you have. Claude models in Model Garden belong to Claude Models on Google Cloud (Google managed), where Google operates the models. The other service, where Anthropic operates the Claude API, shows up in the console as the option labeled Anthropic managed.